**Q: My team runs on AWS and I want to learn Claude properly. Does Anthropic have a course that's tied to Bedrock?**

Yes. Claude Academy, at academy.claude.com, offers a course titled "Claude with Amazon Bedrock". After a course introduction with an overview of Claude models, it moves through these modules:

- Working with the API
- Prompt evaluations
- Prompt engineering
- Tool use
- Retrieval Augmented Generation (RAG)
- Features of Claude
- Model Context Protocol (MCP)
- Agents

The API module starts with accessing the API and making a request, then continues to multi-turn conversations, system prompts, temperature, streaming, controlling model output and structured data. The later modules take up evaluation, tools, retrieval, MCP and agents.